**Q: The vendor's API docs include sample responses. If a Claude for Manufacturing custom connector handles those cleanly, that counts as tested, right?**

No. The custom-connector skill holds that vendor example payloads prove nothing, because customized fields are the norm in manufacturing. Step 10 of its workflow tests against real data instead: it tells Claude to pull actual records, display them to the customer, and ask whether anything expected is missing. The skill singles out that final question as the one that catches a field that quietly wasn't mapped.